**Q: My MCP server reads the API key from a header that isn't in Claude's dropdown. I assumed I could type any header name. Why did "Add" give me an error?**

Header names have to be approved. When you add a custom connector to Claude with the "API key" sign-in method, the Send as setting controls how the key is sent, and "Custom header" is the choice for a header that isn't listed. If the name you enter isn't approved, you see an error when you click "Add." In that case, you can contact Support to request approval for the name. The rule holds on individual Pro and Max plans and when the connector is added for a Team or Enterprise organization.